Catching security issues before code reaches production is a job that AI now needs to help with, because many more such issues were appearing industry-wide rather than at a single company. People also have to keep catching up as capabilities and throughput rise, a situation likened to a "cat and mouse game." These views come from DoorDash co-founder and CTO Andy Fang, who shared them with Claude Code creator Boris Cherny in Anthropic's Office Hours series.